Can content be stored for reuse across Claude requests and still come under zero data retention, or ZDR? Not through the upload feature that hands back a `file_id`. A file sent that way is kept, and it remains until an explicit deletion or until the expiration configured for it. A developer who needs ZDR should know the name and path involved: this is the Files API on Claude Platform, at `/v1/files`, and it is not ZDR-eligible.